**Asking an AI how confident it is**

A confidence check is a follow-up for a user who is unsure about an answer from Claude or another AI. The user asks the AI how confident it is and whether anything might be wrong. According to Anthropic, the AI often knows that it is wrong but just wanted to sound confident. The check is one of Anthropic's tips for dealing with hallucinations, the errors in which an AI makes something up.